Two requests land on a maintainer's desk in one morning. An investor is tired of restating his interests in every new chat, and a developer wants the assistant to study an open-source project's actual files.

Both match suggested extensions to the Chat SDK × Claude Managed Agents quickstart in anthropics/claude-quickstarts, offered once the base bot works. For the investor, a memory store lets the analyst remember the user's interests and past briefs across sessions. It is attached on `sessions.create`:

```
resources: [{type: "memory_store", ...}]
```

For the developer, a GitHub repo mount lets the analyst research an open-source repo from the inside:

```
resources: [{type: "github_repository", ...}]
```

The `...` stands for fields whose exact shapes the project says to take from the `/claude-api` skill's `shared/managed-agents-*.md` docs.